**Q: I did `const answer = await query({ prompt: "Hello" })` with the TypeScript Agent SDK and expected a string back. Doesn't it return a promise of Claude's reply?**

No. In the TypeScript Agent SDK (`@anthropic-ai/claude-agent-sdk`), `query()` returns a `Query` object. That type extends `AsyncGenerator<SDKMessage, void>` and adds further methods of its own. Because it is an async generator, it streams `SDKMessage` values as they arrive, and you read them by iterating it. The `void` in the type means the generator has no final return value to collect, so the content you want is in the yielded messages.

```typescript
import { query } from "@anthropic-ai/claude-agent-sdk";

const q = query({ prompt: "Hello" });

for await (const message of q) {
  console.log(message);
}
```